Tomás has just joined a logistics company as its first data analyst. He keeps a text file of homemade instructions for drafting queries, sizing up tables and describing metrics, and he would like a ready-made starting point instead.

The Data plugin for Claude Cowork fits. It provides skills for SQL generation, table profiling, dashboard specs and metric narratives, and they are already structured to read a data model and write queries against it. Two of them are `/write-query` and `/explore-data`.

At his company an admin manages plugins, and the Data plugin isn't available yet. That doesn't block him, because the plugin is optional for ad-hoc data questions. He can skip it and type a plain prompt in Cowork: paste the business question, ask for the SQL, have it run against the warehouse, and ask what is driving the move.